With Claude Managed Agents, Anthropic supplies the agent harness ready-made. It is pre-built, it can be configured, and it runs in managed infrastructure. Its best uses are long-running tasks and asynchronous work. The Messages API is the alternative on Claude Platform: it offers direct model prompting access and is the better choice when a developer wants a custom agent loop or fine-grained control.